**Amazon Bedrock API key**

An Amazon Bedrock API key lets Claude Code authenticate with a bearer token instead of AWS credentials. The token works only for Amazon Bedrock. It is one of the credential methods in the manual setup of Claude Code on Amazon Bedrock, and it is also among the authentication choices in the login wizard.